**Planning meeting minutes: adopting risk detection for self-hosted Claude Managed Agents**

*Illustrative minutes from a platform team. Risk detection is a feature of self-hosted Claude Managed Agents that runs checks on the sessions of selected agents and reports risks in the console on the team's own server.*

**Item 1: Access.** Dana pointed out that a second business unit wants the same setup but has no access to self-hosted Claude Managed Agents. She will tell them that access is requested through their Anthropic account team.

**Item 2: Server version.** Marek reported that the installed release does not include risk detection. The group agreed that the server must be upgraded to a release that has the feature before any other work is scheduled.

**Item 3: Who enables it.** Lena volunteered, but turning the feature on requires the `admin` role, which she lacks. Marek holds that role and will do it.

**Item 4: Model availability.** The inference credential, meaning the credential that the server uses at the inference provider, has to be able to call Claude Haiku 5.5. Lena will confirm that `claude-haiku-5-5` is callable with it.

**Item 5: Alerts.** The on-call group asked to be notified by email. Email has to be set up on the server first for those alerts, so this task goes ahead of enablement.

**Item 6: Cost and timing.** Dana asked whether the feature could be enabled now and started later. Marek explained that the first check begins immediately once the feature is turned on. That check sends the content of recent sessions to the inference provider, and the team is billed for the calls. Enablement waits until the budget owner has been told.

**Action order:** upgrade the server, verify the credential, set up email, inform the budget owner, then enable the feature.